**Q: A teammate shared a Claude Code skill that runs fine for her. For me it fails with something about Git Bash. Why would a skill care?**

The skill declares that it needs bash. Its frontmatter, the metadata block at the top of the skill, contains this line:

```yaml
shell: bash
```

With that setting the skill requires bash, and when Claude Code can't find Git Bash it reports:

```
Skill <name> requires bash (`shell: bash` in frontmatter) but Git Bash was not found
```

The `<name>` part is the skill's name. The message points to a mismatch between what the skill asks for and what's available on your machine: `shell: bash` is set, and Git Bash is missing.